# Who decides whether a tool call runs

In Claude Managed Agents (beta, header `managed-agents-2026-04-01`), each tool has a permission policy, set in `permission_policy`. The policy determines whether the server allows a call, holds it for your approval, or evaluates it.

With `always_allow`, the server allows the call and nobody is asked. With `always_ask`, the call is held until you approve it. With `auto`, the server evaluates the call and reaches one of three outcomes: allow it, deny it, or pause it for approval.

`auto` is the recommendation for most tools, for a practical reason. Over a long run, a person cannot approve every call, so the server checks each one instead. That check is not a human checkpoint. The server can read earlier tool results, and text in one of them can influence how it evaluates a later call. Three situations therefore call for `always_ask`:

- You cannot undo the changes the tool makes outside the sandbox.
- End-user text that you relay, or text in a tool result, should not be enough to make the tool run.
- A person must review the tool's calls before they run.

A pause passes the decision to your client, which takes on two obligations. The first is to review each paused call before allowing it, because a client that allows everything without showing it to a person has reproduced `always_allow`. The second is to respond at all. A paused session waits indefinitely, so an unattended session needs a client that answers the paused call or interrupts the session. Sessions with async tools differ in one respect: a call that is waiting for approval does not stop the agent's other work.